Setup at a solar-panel installer is scripted with plain HTTP calls, and its site-survey agent needs access to a protected job tracker without a stored token.

Self-hosted Claude Managed Agents handles this with workload authorization grants (beta), in which the server obtains an OAuth access token per agent. The script sends `display_name` and `auth` as JSON to the vault's credentials path, with the version header and both betas:

```bash
curl -sS --fail-with-body "$ANTHROPIC_BASE_URL/v1/vaults/vlt_011CZkZDLs7fYzm3hXhGLUvx/credentials" \
  -H "x-api-key: $ANTHROPIC_API_KEY" \
  -H "anthropic-version: 2026-10-21" \
  -H "anthropic-beta: managed-agents-2026-04-01,self-hosted-2026-12-01" \
  -H "content-type: application/json" \
  -d '{
    "display_name": "Jobs",
    "auth": {
      "type": "wag",
      "mcp_server_url": "https://mcp.example.com/jobs",
      "scope": "jobs:read"
    }
  }'
```

`ANTHROPIC_BASE_URL` points at the self-hosted server. If that server uses single sign-on, the `x-api-key` header is replaced with `Authorization: Bearer <token>`.